**Do I really need a Claude button on my login page if the dialog box handles sign-up?**

We hid our Claude sign-in button behind a tester cookie during testing. Since users will sign up inside Claude anyway, I figured it could stay hidden.

**Answer:** It needs to be visible. Before you request review for sign-up from your connector, a feature of the signing in with Claude beta, show the sign-in button to everyone. People who create an account through the **Continue with Claude** dialog box need that button to sign in again. Make the change after your OAuth app is **Active** and **Who can link** reads **Any Claude user**, and before you click **Submit for review** in the Claude Console.